Why did the stronger model stop talking? A climbing gym's route-setting assistant records that answer after each planning consultation, and the Python script crashes on the occasional call where the field is missing.

The assistant uses the Claude API advisor tool (beta `advisor-tool-2026-03-01`), which lets the request's model consult an advisor model mid-generation. The `content` of the `advisor_tool_result` block has three shapes. Both successful ones carry `stop_reason`: `advisor_result` pairs it with plaintext `text`, and `advisor_redacted_result` pairs it with `encrypted_content`. The failure shape, `advisor_tool_result_error`, has `error_code` instead, which explains the crash.

```python
payload = block.content  # block: an advisor_tool_result block
if payload.type == "advisor_tool_result_error":
    outcome = payload.error_code
else:
    outcome = payload.stop_reason
```

Encrypted advice still reports how it ended. For example, `stop_reason` is `"max_tokens"` when the advisor reaches the `max_tokens` cap set on the tool definition.